**Choosing a code execution version that has REPL state persistence**

A developer who needs REPL state persistence from Claude's code execution tool, meaning Python interpreter state that lasts across requests reusing the container with programmatic tool calling, has two versions to pick from in the beta Claude Messages API. Persistence is the addition that separates `code_execution_20260120` from the earlier `code_execution_20250825`. The other version that offers it is `code_execution_20260521`, declared with the same fixed name:

```json
{"type": "code_execution_20260521", "name": "code_execution"}
```